Gabriel wrote a small MCP server to give Claude Code access to his lab's inventory. The `/mcp` command, which shows servers and their connection status, reports it as connected, yet the tool count is zero and Claude can't use it.

That combination means the server started successfully but isn't returning a tool list. The first step is to select **Reconnect** from `/mcp`.

If the count remains at zero, Gabriel should launch Claude Code with MCP debugging:

```
claude --debug=mcp
```

He can then read the server's stderr, its error output, in the debug log at `~/.claude/debug/<session-id>.txt`. This case is distinct from a server shown as failed in `/mcp`, which means the server didn't start.